Tool result clearing, the `clear_tool_uses_20250919` strategy of Claude API context editing (beta), has a default for each of its five options:

- `trigger`: 100,000 input tokens; clearing starts once the prompt exceeds this.
- `keep`: the 3 most recent tool use/result pairs.
- `clear_at_least`: none, so no minimum amount is required.
- `exclude_tools`: none, so no tool is exempt by name.
- `clear_tool_inputs`: `false`, so tool call parameters stay in place.

Tool calls that the application answered with `status: "running"` are never cleared, and neither are their results.